Commuters ask a transit bot things like "Next train north?" and get one-line replies. Its developer recorded many of these chats on Claude Fable 5.1 and is puzzled that the assistant turns hold only text, with no reasoning to be found.

This is expected. An adaptive-thinking model may answer a short turn without producing a `thinking` block at all, and Claude Fable 5.1 often does so at its default effort. A set of brief exchanges can therefore carry no thinking anywhere.

It matters when those recordings are used to test preserved thinking, the Claude API check that a replayed `thinking` block still matches the conversation that produced it. With no blocks to replay, the run reports zero breaks and says nothing about the bot's code. The developer should count the `thinking` blocks in the captured assistant turns before replaying anything.